**What status should my log line show immediately after a batch cancel?**

*I write an audit-style log entry whenever an operator cancels a Claude Message Batch through the Java SDK, and I want to know what text to expect.*

Expect `canceling`. The `MessageBatch` returned by the Claude Java SDK's cancel call reports that processing status right after the request:

```java
MessageBatch canceled = client.messages().batches().cancel(batch.id());
System.out.println(canceled.processingStatus()); // canceling
```

Note the ending: it is `canceling`, not "canceled". If you later compare the status in code, remember that `processingStatus()` returns a class rather than a Java enum, so use `equals`, as in `batch.processingStatus().equals(MessageBatch.ProcessingStatus.ENDED)`.